**Q: I added `bootstrapOidc.clientId` and `bootstrapOidc.issuer` as separate values in our MDM profile. No error, but users get a device code instead of our SSO page. Why?**

Separate values such as `bootstrapOidc.clientId` do not work in an MDM profile. Claude Desktop on 3P silently uses the device-code sign-in instead, which explains both the missing error and the device code that your users see.

In an MDM profile, `bootstrapOidc`, the key that names your OpenID Connect identity provider for the bootstrap sign-in, must be written as one JSON string. Remove the dotted values and give the single key `bootstrapOidc` a string like this one, with your own values in place of the placeholders:

```json
{"clientId": "your-client-id", "issuer": "https://idp.example.com"}
```